To debug a flaky meeting-minutes service, an engineer wants a log line for every kind of event that passes through while Claude's reply streams in. She has been guessing at type checks and would rather have the complete list.

In the Claude API C# SDK, each streamed item is a `RawMessageStreamEvent`, and the type offers six TryPick methods, each testing for one kind of event:

- `TryPickStart`
- `TryPickDelta`
- `TryPickStop`
- `TryPickContentBlockStart`
- `TryPickContentBlockDelta`
- `TryPickContentBlockStop`

The names leave out the `Message`/`Raw` prefix, so `TryPickMessageStop` does not exist and `TryPickStop` is the one to call. A check goes inside the `await foreach` loop over `client.Messages.CreateStreaming(parameters)`, for example:

```csharp
if (streamEvent.TryPickContentBlockDelta(out var delta))
{
    Console.WriteLine("content block delta");
}
```

These methods suit logging and live display. The final `Message` should still come from the SDK, not from stitched-together deltas.